**When my tool fails I just return "error" and move on. A colleague says I should write proper messages. Does anyone even read them?**

Claude does, and your colleague is right. According to the Claude with Amazon Bedrock course, which names no particular model version for this behavior, Claude will try to call your function a second time if it gets an error. For that reason, tool functions, the plain Python functions you write for Claude to call, should return meaningful errors.

Take a `get_weather` tool that raises a `ValueError` when its `location` argument is empty. A message stating that the location was empty says what went wrong before the second call, while the bare word "error" does not.